# Questions and answers: Pluto's Claude Enterprise surfaces

Pluto is Claude Academy's example organization for a Claude Enterprise rollout. A surface is a place where members use Claude, and admins grant surfaces to Custom-role members through the roles attached to their groups.

**Why does every Pluto group get Claude chat and Claude Cowork?**
Pluto's objective is broad daily use. General-purpose surfaces are also where most members of an organization get their first value from Claude.

**Which groups get Claude Code, and why not all of them?**
Engineering and Platform get it, since writing code is their daily work. Claude Code carries a boundary configuration covering files, commands and network destinations. Holding a specialized surface back avoids configuring boundaries for groups that would never use it.

**Why is Payments-eng waiting for Claude Code?**
Pluto has a constraint: no security escalation from Payments & Trust. To keep it intact, the Payments-eng grant stays off until Pluto's visibility reporting is in place.

**What happens to the other surfaces?**
Pluto phases them in one group at a time, as each group's work calls for them.

**Would a member with several surfaces start on the same model in each one?**
Not necessarily. In Claude Enterprise, one organization default model can resolve to different models on different surfaces. A product where the chosen model isn't available falls back to the recommendation, and Claude Code's managed settings can pin that surface's default model.